The clinical-trial-protocol skill in Anthropic's anthropics/healthcare repository spreads the 12 sections of a protocol over three waypoint files, which are step outputs saved in the `waypoints/` directory. `02_protocol_foundation.md` comes from Step 2 and holds Sections 1-6. `03_protocol_intervention.md` comes from Step 3 and holds Sections 7-8. `04_protocol_operations.md` comes from Step 4 and holds Sections 9-12. Step 5 later joins the three into one protocol.